An internal handover tool at a surveying firm shows an incoming project lead the Claude sessions tied to a job. Its developer currently guesses which projects are the newer kind from their names, and the guess is often wrong.

The Compliance API marks them explicitly. On November 30, 2026, it began covering the new projects experience, in beta for Claude Enterprise organizations. Its project endpoints returned these projects with `is_coordinated` set to `true` and with IDs that start with `chan_`. The remote session endpoints returned their sessions.

The tool reads the project endpoints, keeps the projects where `is_coordinated` is `true`, and passes the chosen `chan_` IDs in the `project_ids[]` filter on the remote session list. That filter returns the sessions of the named projects. It takes only IDs from the new projects experience, so other project IDs don't belong in it.